**Q: Where do my answers end up after the legal-builder-hub setup interview, and what's in that file?**

The cold-start interview of legal-builder-hub, a plugin in Anthropic's anthropics/claude-for-legal repository, tells Claude to save the configuration at this path, creating any parent directories that are missing:

```
~/.claude/plugins/config/claude-for-legal/legal-builder-hub/CLAUDE.md
```

The file contains a `## Who's using this` section, an `## Available integrations` section, your practice profile and the list of installed skills. Its structure comes from a template at `${CLAUDE_PLUGIN_ROOT}/CLAUDE.md`, which Claude uses as the section scaffold when it writes the completed profile.